A Claude Managed Agents session may run one tool call, deny the next, and pause on a third until the developer approves it. That pattern comes from server-side evaluation of every agent or MCP tool call. The events `agent.tool_use` and `agent.mcp_tool_use` describe how each call was evaluated in an `evaluation` field that accompanies `evaluated_permission`. The permission policy behind this behavior, added on September 10, 2026, is `auto`.